**I've done prior art searches for years, and I often start from one known patent. Does the Patlytics connector let me do that, and how much does it return when I pull up a specific patent?**

Yes, it lets you start from a known patent. The semantic patent search in the Patlytics connector can optionally be anchored to a reference patent, though you can also run it from a description alone. When you look up a particular patent, the connector returns its bibliographic data together with the full claims. Both of these tools are read-only, as are all five tools in the Patlytics connector.